The team behind a warehouse inventory assistant has a short system prompt but lengthy tool definitions that go out with every call. They have only ever marked individual text blocks as reusable, and they assume that a text block is the only place where the marker can go.

For prompt caching, the Claude Java SDK accepts the `CacheControlEphemeral` marker in more than one place. Besides `.cacheControl(...)` on a `TextBlockParam`, there is a `.cacheControl(CacheControlEphemeral)` on `Tool.builder()`, which puts the marker on a tool definition, and a top-level `.cacheControl(CacheControlEphemeral)` on `MessageCreateParams.Builder`. The top-level form looks like this:

```java
MessageCreateParams params = MessageCreateParams.builder()
    .model("claude-opus-5-6")
    .maxTokens(16000L)
    .cacheControl(CacheControlEphemeral.builder().build())
    .addUserMessage("How many pallets are in aisle 4?")
    .build();
```

For the inventory tools, the same `.cacheControl(CacheControlEphemeral.builder().build())` call goes on `Tool.builder()`.